The Message Batches API launched on the Anthropic API on October 8, 2024, and Anthropic's announcement also described batch options on two cloud platforms. Customers using Claude in Amazon Bedrock could use batch inference at that time. Support for batch processing for Claude on Google Cloud's Vertex AI was not yet available and was described as coming soon.